A shopper writes to a bookshop, "It happened again." The evening agent has never spoken with this person and has no idea what "again" refers to. She wants the background before typing anything.

In the Shopify Customer Support by Chatway plugin, available in the Claude marketplace, the chatway-customer-context skill is the one to use. Its stated purpose is to understand a customer's history, previous issues and past interactions in Chatway before responding. The listing says to use it when asked for customer history, repeat issues, account context or a handoff brief. The agent's case fits more than one of those: the shopper is describing a repeat issue, and the agent is picking up a customer whom someone else served earlier.